When an unlinked account sends a thinking block that Claude Fable 5.2 or Claude Mythos 5.2 produced for a different account, the block is dropped and the request succeeds. To see which blocks were lost, look in the response's `input_transformations` for entries carrying `reason: "organization_binding_mismatch"`. This reporting applies to Claude Models on Google Cloud (Google managed) and the Claude API, and it requires sending a beta header: `thinking-binding-controls-2026-08-01`.